**Error `-32602` from `skills/get`**

`-32602` (Invalid params) is the error an MCP server MUST return when the URI passed to `skills/get` does not identify a skill that it serves. The rule comes from SEP-2640 (Skills Extension, created 2026-04-23, status Final), where `skills/get` is the method returning the entry of one Agent Skill by URI. The code is not new to the extension: `resources/read`, the standard MCP method for reading resources, uses the same one for unknown resources.